**The user sent a message mid-turn and my harness has a reminder due at the same moment. OK to merge them?**

Keep them apart. A harness notice and the user's words should never share a block when you're working with Claude Sonnet 5.5, which sometimes treats a real user message as possible prompt injection (malicious instructions arriving through content it reads during a task).

Order them this way on the Claude API. The user's words go first, as a text block after the last `tool_result` in the user message that holds the tool results. Your notice follows in its own mid-conversation system message:

```text
user message
  tool_result blocks
  text block: the user's words
system message (mid-conversation)
  harness reminder
```